**Q: Reviewing mcp-server-fhir. The SSRF guard blocks any connection that ends up at a private address, yes?**

Not any. The guard against SSRF (server-side request forgery) in mcp-server-fhir, from Anthropic's anthropics/healthcare repository, matches hostname patterns and does not work at the socket level. It rejects literal private and link-local IPs as well as known metadata hostnames. A hostname that DNS-resolves to a private IP is not rejected, a gap the README labels TOCTOU (time-of-check to time-of-use).

According to the README, this gap is mitigated by the threat model of a server running on the user's own machine, and full socket-level filtering is a follow-up.